Claude Code refusing to start, with an error message that names a settings file, is the behavior to expect from a managed policy file containing broken JSON. The file in that case is `managed-settings.json`, one of the ways an organization delivers managed settings to its machines. Refusing to start is the response to a file that can't be parsed. A file that is valid JSON but holds one invalid entry is handled differently, and the rest of its policy is kept.